A festival organizer looks at the event page that Claude drafted and sees good text sitting on one flat color. She wants the page to have a mood. Anthropic's `<frontend_aesthetics>` prompt, published in "Improving frontend design through Skills" on November 12, 2025, includes an instruction for the layer behind the content:

```
- Backgrounds: Create atmosphere and depth rather than defaulting to solid colors. Layer CSS gradients, use geometric patterns, or add contextual effects that match the overall aesthetic.
```

It names the default to leave behind, solid colors, and offers three techniques: layered CSS gradients, geometric patterns, and contextual effects matched to the overall aesthetic. Anthropic's authors wrote that guiding the model toward more interesting background choices creates depth and visual interest, and that background effects translate cleanly to code that Claude can write. The organizer can include the line in her next request.